`client.beta().sessions().threads().events().stream(EventStreamParams)` is the beta method in the Anthropic Rust SDK that streams the events of one Managed Agents session thread. It calls `GET /v1/sessions/{session_id}/threads/{thread_id}/stream`. Although the Rust call chain includes `events()`, the URL has no `events` segment: `/stream` comes directly after the thread ID, and the path does not end in `/events/stream`.

```rust
// params: EventStreamParams
client.beta().sessions().threads().events().stream(params).await
// GET /v1/sessions/{session_id}/threads/{thread_id}/stream
```